**Pinning down a memo's single point with Claude**

With an outline picked, the next job is to fix the single point that the memo must make. Send Claude the request "Propose a thesis statement for the memo, in one or two sentences. Don't draft anything else yet." Respond with where you agree and where you disagree, and repeat until the wording matches your meaning. Claude Academy's beta course AI Fluency for Scientists uses this as the thesis step of its memo-writing exercise.